**If not inside the tool output, what are my options for steering Claude?**

*Short version: pulled my directions out of `tool_result` on the Claude API. What channels remain?*

Two. The first is a `user` turn placed after the `tool_result` block, the block that returns your tool's output. The second is a mid-conversation system message, which is available only on supported models, so confirm that your model supports it before you depend on it. Either one keeps your directions apart from the tool's data. That separation matters because Claude is trained to treat instructions inside tool results as potentially untrusted third-party content, and it may refuse them or ask the user for confirmation.